A home-made cron job at a bookshop chain asks the container registry for image fingerprints and feeds them to a signature check. It has always passed, so its author wants to use it for the next update to Claude's link with the stock system.

A pass from that job proves less than it appears to. For an MCP tunnel in Claude Enterprise, older signed releases also pass the cosign signature check, so digests copied from the registry could belong to an old release and still look fine. The chart version and the three digests, for the chart, `tunnel-gateway` and `tunnel-client`, are taken from the MCP tunnel releases page instead. Each digest starts with `sha256:`, and the same values fill the placeholders in later upgrade commands. If the signing identity changes, that page also gives the new value for cosign's `--certificate-identity-regexp` flag.